**When a federated service account has to belong to the workspace**

Whether a service account needs membership in the workspace its token is scoped to depends on how the federation rule was enabled. Membership is required when the rule is enabled through `workspace_ids` or through `applies_to_all_workspaces`, and the default workspace counts automatically because membership there is implicit. No such check is enforced when the rule has nothing but the legacy `workspace_id` binding. This behavior belongs to `anthropic_federation_rule`, the Anthropic Terraform provider resource (public beta) that binds an external OIDC identity to Anthropic.